Only 60,000 scanned pages need transcribing for a genealogy site, so its developer assumes that one bulk submission to Claude will hold them all. Together, though, the requests with their images add up to about 700 MB.

In the Message Batches API, which processes Messages requests asynchronously, a single Message Batch has two ceilings: 100,000 Message requests or 256 MB in size, whichever is reached first. The genealogy job is well under the request count but far above the size limit, so size decides how it is divided. At 700 MB, it needs at least three batches, each within 256 MB. A job made of very short text requests could meet the other ceiling first and would be split at 100,000 requests. The splitting code should therefore track both the count and the total size.